Carriers, limits, retentions and the tendering protocol are the coverage details that in-house counsel are asked for when setting up the litigation-legal plugin, along with which lines are in force. The lines named are D&O (directors and officers), EPL (employment practices liability), Cyber and GL/E&O (general liability, errors and omissions). All of this is gathered by the insurance profile question in Pillar 1 of the in-house path of the `/cold-start-interview` skill in anthropics/claude-for-legal.